Hector keeps the books for a family hardware store and has asked Claude, in the desktop app, to tidy up a folder of receipts on his laptop. Before any sorting happens, a line appears: "Setting up Claude's workspace..." He worries that the app has frozen or hit an error. The message belongs to Claude Cowork, the mode in which Claude works through the steps of a task he describes, and it reports a download. Claude Desktop is fetching the workspace that it uses to run tasks on his computer. Working in a folder on his own machine requires Claude Desktop, where he selects **Cowork** in the message box and picks the folder under **Project or folder**.